A systems administrator named Ola wants to control a dangerous delete command in Claude Code. She opens `/permissions`, where rules are added, and types only the command itself:

```
rm -rf
```

Claude Code turns the rule down, and she wonders what she did wrong.

The refusal comes from an improvement in Claude Code 2.1.332. Since that release, `/permissions` refuses a rule that would be skipped at the next start, and it shows the reason. A rule such as `rm -rf` with no tool name is one of those, because it would be skipped when Claude Code next started. Ola learns about the problem while she is entering the rule. She reads the reason on screen and rewrites the rule so that it includes a tool name.